**Q: The Claude usage endpoint allows 31-day ranges, so I can pull a month of per-minute data in one request, right?**

No. The 31-day span is the general maximum on the Claude API's beta `GET /v1/organizations/analytics/usage` endpoint, but minute buckets have a tighter one. With `time_bucket_width="1m"`, the range may span at most 24 hours. It drops to at most 6 hours when `group_by[]` includes `claude_project_id` (a claude.ai Project) or a tag. This request uses the full 6 hours allowed for per-Project minute data:

```
GET /v1/organizations/analytics/usage?starting_at=2026-03-01T00:00:00Z&ending_at=2026-03-01T06:00:00Z&time_bucket_width=1m&group_by[]=claude_project_id
```

`ending_at` is required whenever `time_bucket_width` is set. To cover a longer period, send several requests with shorter ranges. Access requires a `read:analytics` key or an Admin API key, and organizations with HIPAA readiness enabled get a 400 error.